`references/accounts.md` is a reference file in the rest-api skill of the Zoom plugin, a partner-built Claude plugin kept in Anthropic's GitHub repository anthropics/knowledge-work-plugins. It describes itself as the authoritative endpoint inventory for the Zoom Accounts API. The file mirrors the official Zoom API Hub OpenAPI document for the Accounts product area, and the HTTP methods and paths it lists are generated from that document's `paths` object. Its full location in the repository is:

```
partner-built/zoom-plugin/skills/rest-api/references/accounts.md
```